Marisol, a data analyst who writes scripts in VS Code, has been told that she can add extra capabilities to Claude. She has clicked through several icons around the window and still hasn't found where those additions are listed.

What she needs is the plugins dialog of the Claude Code VS Code extension, and she can reach it by typing a command. Plugins add skills, hooks, and Model Context Protocol (MCP) servers to Claude Code. Marisol opens a file, clicks the Claude icon at the top right of the editor to show the chat panel, and goes to the prompt box at the bottom. There she types:

```text
/plugins
```

The plugins dialog opens. From it she can install a plugin, configure or uninstall one, and manage marketplaces.